A publisher's back-office tool, written in C#, drafts summaries of crime novels. Now and then the model declines a request, and Amara, who maintains the tool, has wrapped every call in a hand-written retry that switches to another model.

Fallbacks on refusal cover this case. Version 12.28.0 of the Anthropic C# SDK, released on 2026-06-09, added support for the models `claude-mythos-5` and `claude-fable-5`, together with server-side fallbacks on refusal, where the fallback happens on the server instead of in her code. The same release added client-side fallbacks middleware, meant for API providers that do not support server-side fallbacks. Amara upgrades to 12.28.0 or later and picks by provider: server-side fallbacks where the provider supports them, and the client-side middleware where it does not.